**Same tool, different caller**

A freight-pricing agent has a slow custom tool, `quote_lane`. Sometimes Claude calls it directly, and sometimes code that Claude wrote calls it through programmatic tool calling. A second custom tool, `find_carrier_tools`, returns `tool_reference` blocks. Dele would like both tools to acknowledge a call instantly and finish later.

In the Claude API, that behavior is an async call: the first `tool_result` carries `"status": "running"`, and a late result follows. Being a custom tool is necessary but not sufficient, and two exclusions apply here.

A call that Claude's code made through programmatic tool calling can't be async, so only the direct `quote_lane` calls can get a running result. A call whose result contains `tool_reference` blocks can't be async either. For `find_carrier_tools`, Dele waits until the tool has finished and sends the blocks in one final result, as the call's first result.